`pptx`, `xlsx`, `docx`, and `pdf` are the pre-built Anthropic skills in Claude Managed Agents (beta). In that order, they cover PowerPoint, Excel, Word, and PDF handling. A skill is a filesystem-based resource that gives an agent domain expertise, and these four target common document tasks. Every workspace already has them, so nothing must be created or uploaded before attaching one to an agent.